The `thinking` field, when named in the text of a 400 error that follows a model switch, points to request validation on the Claude API. The model now receiving the conversation rejects that `thinking` configuration. It is not a binding failure, meaning a replayed thinking block failing its preserved-thinking checks. The repair leaves `messages` as they are and selects a `thinking` setting and message shapes that each model in the route accepts.